# Walkthrough: A First Proposal for an Owner with No Template or Voice Profile

Consider an owner using the proposal-builder skill from Anthropic's Small Business plugin who has neither a proposal template nor a voice profile. The skill's instructions lead Claude through these steps.

**Settling the voice.** A proposal's tone is meant to match the owner's shared voice profile, because the customer has usually already exchanged mail with the owner and a document that reads nothing like those emails is jarring. With no profile on file, Claude asks for three emails the owner was happy with. Should the owner decline, Claude writes plain and neutral and says that the proposal is un-voiced. Inventing a personality is ruled out.

**Drafting.** The language stays plain, since small-business owners sell to people who read on a phone between jobs. Claude leaves out the standard padding, meaning no mission statement, no "why choose us" section and no stock handshake photos. The skill's reason is that such owners win by being clear and responsive, and padding undercuts both.

**Formatting and delivery.** Claude applies the owner's logo and colors if they are available, right-aligns the price table's numbers in currency format, and puts page numbers and the proposal number in the footer. Past two pages, the signature block moves to its own page. The owner receives two files, a PDF because the customer wants one and a DOCX because the owner sometimes needs to edit.

**Offering to keep the layout.** If the proposal comes out well, Claude offers a single time to save the layout as the owner's standard proposal template. On a yes, Claude stores it so that later runs match. The skill describes this as the difference between saving an evening once and saving an evening every week.